# How to Set Up Categories and Templates for a Claude Routing Workflow

A routing workflow on the Claude API classifies each request and then handles it with a prompt built for that class. These steps prepare one for a tool that generates video scripts from a user's topic.

**1. Define the categories.** This comes first: list the types of content that the application might need to produce. A script generator could use six genres.

| Genre | Character of the content |
|---|---|
| Entertainment | High-energy and culturally relevant, with trendy language |
| Educational | Clear, engaging explanations with relatable examples |
| Comedy | Sharp and unexpected, with clever observations and timing |
| Personal vlog | Authentic and intimate, with conversational storytelling |
| Reviews | Decisive and experience-based, highlighting strengths and weaknesses |
| Storytelling | Immersive, using vivid details and emotional connection |

**2. Write one prompt template per category.** Each genre gets a full script generation prompt of its own, containing a "TOPIC" placeholder for the user's subject. The educational template, for instance, might ask Claude to "develop a clear, engaging script that transforms complex information into digestible insights using relatable examples and thought-provoking questions."

**3. Write the categorization prompt.** This prompt asks Claude to choose among the genres. It can wrap the topic and the list of options in XML tags, and the server sends it as a user message:

```
Categorize the topic of a video into one of the listed categories:
<topic>Python functions</topic>

<categories>
- Educational
- Entertainment
- Comedy
- Personal vlog
- Reviews
- Storytelling
</categories>
```

The category that Claude returns determines which template from step 2 the server uses to generate the script.